An in-house counsel is reviewing a brand that her company may buy. She wants background on its ownership trail, its fame and related classes, and she wants to know what else Claude could look up if she adds a trademark plugin.

The GleanMark plugin, which gives Claude live access to the U.S. trademark record, lists these lookup tools among others:

```
get_chain_of_title
get_cited_mark_history
get_class_relationships
get_fame_profile
get_correspondent_marks
get_correspondent_specialization
get_client_portfolios
get_client_ttab_activity
```

Her three topics match the names `get_chain_of_title`, `get_fame_profile` and `get_class_relationships`, and `get_cited_mark_history` sits alongside them. Two more names refer to correspondents: `get_correspondent_marks` and `get_correspondent_specialization`. The last two refer to clients, and TTAB in `get_client_ttab_activity` means Trademark Trial and Appeal Board. GleanMark's listing says Claude reads a user's own portfolios, clients and deadlines when the user is signed in with a GleanMark account, within the user's plan. All eight of these tools only read.